`docs:read` and `docs:write` are the Zoom Docs entries in the classic OAuth scopes reference of the partner-built Zoom plugin (`anthropics/knowledge-work-plugins`). Each scope is a permission an app can hold. `docs:read` gets the basic info of a file and covers two APIs, Get metadata of a file and List all children of a file. `docs:write` edits the basic info of a file and also covers two, Create a new file and Modify metadata of a file.